`scripts/check.py` is the pre-push check in Anthropic's anthropics/financial-services repository (Claude for Financial Services). Contributors are told to run it before pushing:

```bash
python3 scripts/check.py
```

It lints every manifest and verifies that all cross-file references resolve. It also fails if any bundled skill, meaning the copy an agent carries, has drifted from its source in the vertical plugin.